**What's this `wrkspc_` string a coworker pasted me for Claude Platform on AWS, and where does it go?**

It's a workspace ID. Claude Platform on AWS is the Anthropic-operated Claude platform that you reach through your AWS account, and its inference and resource requests each target a workspace. You name the workspace by sending its ID in the `anthropic-workspace-id` header on those API calls:

```text
anthropic-workspace-id: wrkspc_01AbCdEf23GhIj
```

The IDs use a tagged format: the prefix `wrkspc_`, then an alphanumeric identifier. Send the whole value, prefix included. The Admin API workspace endpoints, which create, list, get, update, and archive workspaces, are an exception and don't require this header.